The Binder Gauntlet guide, part of Anthropic's anthropics/life-sciences repository, warns against adding unrelated activities to its binder design use case statement in order to "cover" them. The examples it gives are antibody humanisation, clinical protocol review and literature mining. Each such activity should be declared to the program as its own use case, separate from the statement about designing and screening protein binders.